**Q: I'm an engineer, not an analyst. Am I right that Stairwell also uses Claude on its own code, apart from the threat data?**

You are. Anthropic's case study on Stairwell calls this use Code Intelligence: the cybersecurity company's team uses Claude for internal code generation and for codebase search. The case study credits Claude's large context window, the amount of text the model can take in at once, with letting the team search and understand Stairwell's extensive codebase more effectively. It does not name the model version. Code Intelligence is one of three ways the case study says Claude enhances Stairwell's platform, alongside Threat Analysis and Security Reporting.